Getting from an unreviewed contract to a scheduled consultation with a licensed attorney takes two steps with one Claude marketplace plugin. The AI-driven risk assessment comes first: attach or paste the contract, then enter `/review-contract`. Any issues the analysis flags can next be taken to an attorney by booking through the `attorney-assist` skill, for which a LegalZoom Business Attorney Plan is needed. This is the workflow that the LegalZoom plugin's listing describes.